**We run Datasite and our deal is a healthcare acquisition. What do we change in the `diligence-grid` template?**

Two things need adapting: the connector and the column schema. The template in anthropics/claude-for-legal enables Box and Google Drive by default. Teams running iManage or Datasite as primary flip the `default_config` in `agent.yaml`, and an Intralinks or Datasite data room needs an entry added to `mcp_servers` and `tools` with the matching MCP URL. For columns, the default is the M&A diligence standard in `corporate-legal/skills/tabular-review/references/ma-diligence-columns.md`. That reference has additions for tech/IP, healthcare, real estate, government contractor and regulated financial deals, so use the healthcare ones.